**Calls that originate in a mod**

An installed Claude Code mod can be involved in a tool call in two ways: it can answer on a call that Claude makes, or it can make a tool call itself. For the second kind, writing a deny or ask entry against the tool is not a dependable way to stop the call. Claude Code's guidance is that a permission rule shouldn't be relied on for that purpose.